**Seeing what each Claude Desktop project costs**

To break spending down by project, an organization with a third-party (3P) deployment of Claude Desktop can look at its OpenTelemetry data for chats, tasks, and Code sessions in projects on users' computers. A project name is present only some of the time: `claude.project.name` is guaranteed for chats and tasks in `managedProjects`, not for everything. The identifier meant for per-project cost, which v20.12914.0 added on 2026-12-31, is `claude.project.id`.